**Q: Limits on Agent Skills in the Claude API? Count per call, bundle size, and does zipping help?**

There are two numbers to know. One Messages API request can list up to 20 Agent Skills (folders of instructions, scripts and resources) in its `container` parameter. A Skill upload is capped at 30 MB.

Zipping won't get you around the size cap. You may upload a zip archive, but the 30 MB figure is measured uncompressed, and it covers all of the Skill's files added together. A folder holding a 20 MB resource and a 15 MB resource totals 35 MB and is over the limit, however small the archive turns out. Check the unpacked size of the directory before uploading.